**The `storage` object in a data controls update response**

`storage` is the field of the Update Google-Managed Project Data Controls response (a beta Claude API endpoint) that reports a Google Cloud project's customer-owned storage control. Anthropic's sample 200 response gives it a `type`, shown as `"disabled"`, and a `retired_buckets` array. Every entry there holds `bucket_name`, `expires_at`, `project_number` and `region`. The sample uses placeholder strings for the bucket name and project number.

```json
"storage": {
  "retired_buckets": [
    {
      "bucket_name": "bucket_name",
      "expires_at": "2019-12-27T18:11:19.117Z",
      "project_number": "project_number",
      "region": "us"
    }
  ],
  "type": "disabled"
}
```